Priyanka builds a tutoring app for Android that lets students sign in with Zoom, and she needs a random secret string for each login that can travel safely in a URL. The PKCE guide in the Zoom plugin's OAuth skill, a partner-built plugin in Anthropic's knowledge-work-plugins GitHub repository, calls this string the code verifier. PKCE (Proof Key for Code Exchange) is the OAuth 2.0 extension for public clients such as mobile apps, which cannot keep a client secret.

The guide's Kotlin code fills a 32-byte array from `java.security.SecureRandom` and encodes it with `android.util.Base64`:

```kotlin
import java.security.SecureRandom
import android.util.Base64

val bytes = ByteArray(32)
SecureRandom().nextBytes(bytes)
val verifier = Base64.encodeToString(bytes, 
    Base64.URL_SAFE or Base64.NO_WRAP or Base64.NO_PADDING)
```

The three flags, `URL_SAFE`, `NO_WRAP` and `NO_PADDING`, are combined with `or` in a single argument.